**Q: I'm new to all this and I have a little shop plus a mailing list on Hostinger. Is the Claude plugin only for developers pushing code, or can it help with the business side too?**

It handles the business side as well. With the Hostinger Connector plugin, Claude can manage your Hostinger mailboxes, online stores, email marketing contacts, subscriptions and orders. Those capabilities sit under service areas the plugin lists, including Email, Ecommerce, Email Marketing, and Subscriptions & Payments. Your shop would come under online stores and your mailing list under email marketing contacts. The plugin is used from Claude Code, and it has no commands to memorize: you describe the task, and Claude picks the right tool.